**`WEBHOOK_SECRET` in the Zoom plugin's scribe skill**

`WEBHOOK_SECRET` is the HMAC secret used to verify the signatures on Zoom callbacks. It is one of two webhook variables, alongside `WEBHOOK_URL`, in the environment-variable reference of the scribe skill, part of the partner-built Zoom plugin in Anthropic's knowledge-work-plugins GitHub repository. The reference rates it "Optional but recommended".

```bash
export WEBHOOK_SECRET="your_hmac_secret"
```